**READMEs and CI config beside resource files**

Ordinary repository files can share a directory tree with Claude API resource definitions. A README or CI configuration file with no kind signal (no top-level `type`, no resource directory, no kind-prefixed name) is passed over when `ant apply` walks the tree. Take care when passing such a file as an explicit argument, though. Named Markdown falls back to being an agent, and named YAML or JSON produces an error. The command requires `ant` CLI 1.30.0 or later.